A city archive is digitizing about six hundred planning permits, and its developer wants three things done in order: extract the details from each permit, compare them across neighborhoods, and write a summary. Her current script starts one agent per file and tracks progress in a spreadsheet that she updates by hand.

Claude Managed Agents has a feature for work of this shape, called dynamic workflows. The agent runs many agents in phases as a workflow run that proceeds in the background. It fits jobs that span hundreds of documents or many sources, and her extract, compare and summarize stages are a phased job over hundreds of documents.

She enables it in the `multiagent` field of the agent configuration and adds a system prompt line that says when to start a run:

```json
"multiagent": {
  "type": "multiagent_20261001",
  "workflows": {"type": "enabled"}
}
```